**Q: Default feed for US federal regulators in the regulatory-legal plugin is the Federal Register API, right?**

Right. When `/regulatory-legal:cold-start-interview` maps free feeds to your watchlist (the list of regulators you want monitored), it uses the Federal Register API at federalregister.gov/api as the default for any US federal regulator on that list. The skill, part of the regulatory-legal plugin in Anthropic's claude-for-legal repository, describes this API as "the stable primary source for US federal agencies." It returns structured data by agency, document type, effective date and comment deadlines. Regulators that aren't US federal agencies are handled differently: Claude asks you for a feed URL or points you to the agency's website.